An organization unsure which of two security controls to choose may find that one takes a capability away entirely while the other only throttles it. In that case of doubt, the control that removes the capability is the one to prefer. This advice comes from Anthropic's guide on Zero Trust for AI agents, which also says that friction-based mitigations such as rate limits degrade significantly against an adversary that can grind through tedious steps at scale.